**`@file` references in the `ant` CLI**

An `@file` reference is a feature of Anthropic's `ant` command-line tool, which exposes Claude API resources as shell subcommands. When a string inside a request body on stdin, or inside a structured flag value (a flag that takes relaxed YAML or JSON), starts with `@`, `ant` treats the remainder as a file path and substitutes that file's contents. The value should be wrapped in quotes:

```yaml
system: "@./prompt.txt"
```

With this line, the request carries the text of `prompt.txt` in its `system` field.